Two buttons in a school district's staff console have started failing with 400 errors: the one that changes a teacher's role in Claude Enterprise and the one that removes a teacher. The page that lists everyone loads normally.

The pattern points to the district's single sign-on setup. The Admin API refuses certain writes when the identity provider is in charge of the thing being changed:

| The identity provider manages | Setup | Returns 400 |
| --- | --- | --- |
| Roles | Advanced SSO or advanced SCIM provisioning | Role updates |
| Membership | SCIM provisioning | Member removals |

Reads work regardless, which explains the healthy member list. The console's developer can keep the read-only views and drop whichever button the setup blocks: the role change where the identity provider manages roles, and `DELETE /v1/organizations/users/{user_id}` where it manages membership. Signing a member out everywhere (in beta) still works in every single sign-on mode.